**Starting from today's commits with dependencies already in place**

Every time Mei opens an isolated copy of her JavaScript storefront for Claude Code, two things go wrong. The commits she made this morning but hasn't pushed are missing, and the dependency folder isn't there, so she copies it over by hand.

Two sub-keys of the `worktree` setting in Claude Code's `settings.json` solve both problems together:

```json
{
  "worktree": {
    "baseRef": "head",
    "symlinkDirectories": ["node_modules"]
  }
}
```

With `"baseRef": "head"`, each new git worktree branches from her current local `HEAD`, unpushed commits included, rather than from the default `"fresh"` starting point of `origin/<default-branch>`. The `symlinkDirectories` entry links `node_modules` from the main repository into each worktree, so the directory isn't duplicated on disk. Mei can put this block in her user, project, or local settings file.